A marketing agency's deployment pipeline uploads a new brand-voice plugin and, seconds later, tries to hand it to Claude. The second step fails with `400`:

```text
plugin_ids: names a Plugin that is not available to the organization
```

The pipeline calls the Claude Tag API (beta, for Claude Enterprise organizations only) to add the plugin to a Bundle, the collection of instructions, repositories, plugins and credentials that Claude uses. The code is `plugin_not_available`, meaning that an added ID names no plugin that the organization can add.

Timing is the likely cause here. When this error follows right after an upload, the pipeline should retry once the plugin's content scan has finished. When the plugin wasn't just uploaded, the developer reads the IDs in `error.details.plugin_ids` and checks each one against the conditions for adding plugins.